For a print-on-demand poster shop, an agent's script calls a shipping-rate service with a key supplied through an environment variable. The developer wants a checklist of everything that controls where the key can be used.

With a vault in Claude Managed Agents (beta), the secret stays outside the sandbox and the script sees a placeholder. Three limits govern this environment variable credential:

- the hosts that the credential itself allows
- the credential's injection location
- the allowed hosts of the environment

Each deserves its own review, because limits in Managed Agents do not replace one another. Narrowing the environment to the shipping host, for instance, does not prevent the agent from using the key on that host. What the key may do once it gets there must be restricted at the shipping service that issued it.